The connector-neutrality file in Anthropic's small-business plugin states that "identity is the product, not the registration": `small-business:<name>` and `<name>` are one connector. Skills are told to call whichever entry is authorized and never both. When both are authorized, the owner's account-level entry is the one to use, because it already has consent and survives a plugin uninstall. Two registrations of a single vendor never trigger the source-of-record question, which is reserved for two different vendors in a category.